**Q: I'm reviewing the agents-md mod in Claude Code before writing my own plugin. Which engine APIs does it rely on?**

Hooks have the form `($, e, next)`, and agents-md makes seven calls on `$`: `fs.ancestors`, `session.root`, `session.cwd`, `env.get`, `ui.log`, `telemetry.log` and `telemetry.mark`.

Two of them have details worth knowing. `fs.ancestors`, which the mod uses to find `AGENTS.md` files, finds nothing on a thin client, whose workspace files are remote, and the engine's own walk behaves the same way. `env.get` reads `HOME` and `USERPROFILE` once per load, so that a `~/` path the model hands to a Read resolves where the Read tool reads it. The profile is tried first on a Windows spelling of the working directory.